**Q: Does each employee have to install or activate something before using Claude Tag? And who's allowed to turn it on?**

Employees do nothing individually. Claude Tag, which requires a Team or Enterprise plan, gets set up a single time at `claude.ai/admin-settings/claude-tag`, and the person doing it must be an Owner in your Claude organization. The page at that address guides the Owner through the steps. As soon as the Owner launches, everyone in a Slack channel that Claude is in can start using it right away, without per-user setup. An Owner can restrict who may use Claude if the open default doesn't suit you.